A build command that no longer runs, a required tool nobody mentioned, or a file structure that has since changed are all problems to flag in a CLAUDE.md file. The same goes for absent env vars or config, test scripts that have changed, and non-obvious patterns that were never captured. Labelled stale commands, missing dependencies, outdated architecture, missing environment setup, broken test commands and undocumented gotchas, these are the six common issues named by the claude-md-improver skill in the CLAUDE.md Management plugin (anthropics/claude-plugins-official).